**Building forms faster with AI in Claude**

Someone looking through the Claude marketplace for a quicker, AI-assisted way to make forms will find a plugin whose tagline reads "Create beautiful forms". That plugin is Tally, and the forms it helps create are Tally forms. Speeding up their creation with AI is the purpose stated in its entry, which is located at claude.com/marketplace/plugins/tally.